`input_json_delta` is the delta type that carries the query when Claude's web search tool runs in a streamed Messages API response. A `content_block_start` event first opens a `server_tool_use` block named `web_search`. The query then arrives in `partial_json`:

```sse
event: content_block_start
data: {"type": "content_block_start", "index": 1, "content_block": {"type": "server_tool_use", "id": "srvtoolu_xyz789", "name": "web_search"}}

event: content_block_delta
data: {"type": "content_block_delta", "index": 1, "delta": {"type": "input_json_delta", "partial_json": "{\"query\":\"latest quantum computing breakthroughs 2025\"}"}}
```

The stream pauses for the search. Another `content_block_start` then brings a `web_search_tool_result` block, whose `tool_use_id` repeats the id `srvtoolu_xyz789`, and Claude's answer with citations comes last.